Suppose Claude left a finding on your GitHub pull request and you want to clear it without changing the code. Resolve the comment's thread on GitHub yourself; this is how you dismiss a finding from the managed Code Review service. Look at the pull request's checks first, because if a **Claude Approvals** check is among them, your resolve may not be counted by it.